**When the settings file is missing**

A project may have no `.claude/plugin-name.local.md` file at all, since this settings file for Claude Code plugins is managed by the user and kept out of git. A plugin should have good default values ready for that situation, and the settings it does expose should stay simple. Both recommendations come from the plugin-settings skill, which is included in the plugin-dev toolkit in the GitHub repository anthropics/claude-plugins-official.